A manager who wants colleagues and AI agents to operate as a single team usually has several questions: how the arrangement works, what other companies have learned from it, and where to begin. Claude Academy gathers material on all three in one place. Readers find explanations of human-agent teamwork, accounts from companies already doing it, and starting points for Claude Tag or a self-built agent. The collection is titled "Building effective human-agent teams".